Two items are put in front of the supervising professor for confirmation when a law school clinic's CLAUDE.md context file is written: the supervision choice and the practice-area templates. An offer to preview the student onboarding command, `/legal-clinic:ramp`, follows. Both instructions to Claude come from cold-start-interview, the setup skill of the legal-clinic plugin in Anthropic's claude-for-legal GitHub repository.